The Anthropic managed form of Claude Models on Google Cloud offers adaptive thinking on seventeen models, in both the Messages API and Managed Agents. Supported are Claude Fable 5.2, 5.1 and 5; Claude Mythos 5.2, 5.1 and 5; Claude Opus 5.6, 5.5, 5, 4.8, 4.7 and 4.6; Claude Sonnet 5.6, 5.5, 5 and 4.6; and Claude Haiku 5.5. Adaptive thinking has Claude determine whether each request needs thinking and how much.